The dependency file of a courier dispatch service hasn't been updated in months. One morning the logs show that a pickup tool ran with half of its input, on a turn where Claude's output didn't fit the schema. The service calls `claude-opus-5-6` through the SDK's tool runner, a beta helper that executes tools when Claude requests them.

The SDK's release date is the first thing to check. On models later than Claude 5.5, the stop reason `schema_enforcement_failed` can mark such a turn, and the runner normally leaves that turn's tool calls unexecuted. SDK versions released before August 26, 2026, are an exception: they can run those calls, even an unfinished one. Moving to the latest version of the SDK, in whichever language the service uses, removes this case.